A teardown script for Claude Platform's Workload Identity Federation (WIF) should retire federation rules before issuers and service accounts, because the Admin API answers `400` for an issuer or service account that a live rule still references. Rerunning the script is safe, since repeating the call on an already-archived resource succeeds. The operation involved is archiving, an idempotent soft delete, shown here in the Anthropic Python SDK:

```python
client = anthropic.Anthropic()

client.organization.federation.rules.archive("fdrl_01ABCDEFabcdef0123456789XY")
client.organization.federation.issuers.archive("fdis_01ABCDEFabcdef0123456789XY")
client.organization.service_accounts.archive("svac_01ABCDEFabcdef0123456789XY")
```